Inheriting a team often means inheriting a pile of old tickets. A newly promoted software manager cannot tell which items are owned, which are easy and which hide difficult decisions.

Anthropic's article "Building effective human-agent teams" (June 24, 2026) describes an Anthropic engineering leader with a new team and a big backlog. He invited a few humans and a few agents to sort and prioritize it. One set of agents read all the items, figured out whether anyone was working on them, and assigned a complexity score to anything unowned. The other set filtered the list to medium and low complexity items and created code changes. At the beginning, humans reviewed every agent decision and marked any that required human input. They then taught the agents to surface those decisions directly, so decisions with hard tradeoffs always had a human in the loop.